In Anthropic's Small Business plugin, the ap-processor skill covers the case where a cost belongs to open jobs but the division among them is unknown. Claude is told not to split it evenly. The skill's bad example takes a USD 3,400 supply invoice with three jobs open and codes USD 1,133 to each. The prescribed handling is to code the full amount to the most likely job, flag it as unsplit, and ask the owner.